`CompleteResultResponse` is the successful response that a Model Context Protocol (MCP) server returns for a `completion/complete` request, in which a client asks for completion options. In schema version 2026-07-28 it has three fields, all required: `jsonrpc` with the value `"2.0"`, an `id` of type `RequestId`, and `result`, which is a `CompleteResult`.

```ts
interface CompleteResultResponse {
  jsonrpc: "2.0";
  id: RequestId;
  result: CompleteResult;
}
```